**`AssistantMessage` (Claude Agent SDK)**

`AssistantMessage` is the Claude Agent SDK message that carries Claude's output during the agent loop. The SDK emits one for every content block in a response, and each message holds exactly one block, such as text or a tool call. The closing text-only response, which has no tool calls, arrives this way too. When a single response contains several blocks, the resulting messages all share one message ID. This applies to the Python and TypeScript SDKs alike.